# Design note: modeling reversible events from the Claude Compliance API feed

Our admin dashboard ingests `GET /v1/compliance/activities` from the Claude Compliance API. Several activity types come in pairs in which one event undoes another, so the dashboard stores both halves and shows them side by side.

| Opening activity | Reversing activity | Distinguishing field |
|---|---|---|
| `step_up_credential_enrolled` | `step_up_credential_revoked` | `credential_id` |
| `slack_workspace_claimed` | `slack_workspace_claim_revoked` | `scope` |
| `subscription_cancellation_scheduled` | `subscription_resumed` | none specific to the type |

**Passkeys.** The enrollment activity says that a user enrolled a passkey for confirming sensitive actions on their account. The revocation activity says that such a passkey was removed from a user's account. Both carry `credential_id`, a string like `"sucr_..."` that identifies the credential concerned, so we store it as the key of the passkey row.

**Claude in Slack.** A claim connects Slack to the organization and a revocation disconnects it. On both, the optional `scope` field states how far the event reaches. The value `workspace` touches a single Slack workspace, whereas `enterprise_grid` touches all workspaces of a Slack Enterprise Grid organization. The dashboard prints the scope beside each event and shows "unknown" when it is absent or null.

**Subscription cancellation.** This pair runs the other way around, because the opening event is the negative one. A `subscription_cancellation_scheduled` activity means that cancellation was set for the end of the billing period, and `subscription_resumed` means that the scheduled cancellation was reversed. We therefore display "cancellation scheduled" after the first and clear that label after the second. Neither type adds fields beyond the common `type`, `actor`, `id`, `created_at`, `organization_id` and `organization_uuid`, so we pair them by organization and time.